Henrik is writing a grant application with several parts. His habit is to open a chat, request the first section immediately, and explain the background piecemeal whenever a draft misses the mark.

Claude Academy's AI Fluency course advises some preparation before execution. Henrik should start a conversation with Claude, explain the project they will work on together, and plan his Description approach by discussing three sets of questions with Claude. Product Description asks what outputs he needs for each task, and in what format, style, length and level of detail. Process Description asks how Claude should approach each task and whether it should follow particular methods, frameworks or steps. Performance Description asks what collaborative behavior he wants, such as concise or detailed, challenging or supportive. The purpose of the discussion is to establish clear expectations before drafting begins.